**Do users have to start over in new sessions after a pause ends?**

*I paused a flagged agent in self-hosted Claude Managed Agents, applied the risk detection fix, and I'm about to resume. I've drafted a note saying all stopped sessions are finished for good.*

Revise that note. After you resume, a session that the pause stopped picks up again when it receives its next message. The agent can also start new sessions once more. What your note should mention is the sandboxes: the pause ended them for all of the agent's sessions, and resuming leaves them ended. So the accurate wording is that stopped sessions continue at their next message, without the sandboxes they had before the pause being restored.